**I'm new to administering Claude Code. I was going to put `"DISABLE_PROMPT_CACHING": true` at the top level of our managed settings JSON. Is that the right shape?**

Two things need to change. `DISABLE_PROMPT_CACHING` is an environment variable, so it belongs inside the `env` block, and its value is the string `"1"`, in quotes. A `managed-settings.json` that disables Claude Code prompt caching for your organization looks like this:

```json
{
  "env": {
    "DISABLE_PROMPT_CACHING": "1"
  }
}
```

This variable covers all models. Prompt caching normally lets the API reuse the unchanged start of each request and fully process only what is new, so once this setting applies, the whole history gets reprocessed on each turn.